**Q: If an MP3 chunk fails to decode in the ElevenLabs <> Claude voice script, that throws an error and drops the WebSocket, doesn't it?**

No. The voice assistant script in the ElevenLabs <> Claude cookbook, in Anthropic's claude-cookbooks repository, skips MP3 chunks that fail to decode, using a try-except pattern in its audio decoding logic. That keeps errors from appearing in the console, but it may leave brief gaps in the audio that are heard as pops or clicks.

According to the cookbook, audio playback continues normally, the pops or clicks are usually imperceptible or minor, the WebSocket connection remains stable, and no functionality is lost.